**Q: Claude Code keeps ignoring one line in my `CLAUDE.md`. I'm about to stick IMPORTANT in front of it in caps. Will that do the trick?**

Probably not. When Claude repeatedly misses a line that is in `CLAUDE.md`, there are two explanations, and emphasis addresses neither.

The file may have grown long enough that the line gets lost. Shorten it by removing whatever Claude can work out from the code; `/doctor` suggests such cuts.

Otherwise, the line is a rule that can't have exceptions, such as "Never edit the generated client in `src/gen/`". However strongly you word it, following a `CLAUDE.md` line on a given turn remains Claude's call. A rule like that belongs in a hook, which you configure and Claude Code applies itself instead of leaving it to the model.